**Q: Message Batch gone, results gone too. Can I confirm it was deleted?**

Yes. Query the Claude Compliance API's activity feed, `GET /v1/compliance/activities`, and pass `platform_message_batch_deleted` in the `activity_types[]` filter. That type records a Message Batch being deleted, together with its results, through `DELETE /v1/messages/batches/{message_batch_id}`. The deletion covers both, which would explain why the results vanished along with the batch.

```http
GET /v1/compliance/activities?activity_types[]=platform_message_batch_deleted
```

Two things to watch: `activity_types[]` can't be combined with `exclude_activity_types[]` in one request, and a page may hold fewer than `limit` activities while `has_more` is still `true`. Keep paging until `has_more` is `false` before you decide that no deletion was recorded.